Before a Claude Code slash command deletes all cached data, it can tell the user what is about to be removed and ask for approval, using AskUserQuestion with the header "Confirm" and the options Yes and No. The command then branches:

```markdown
If user selects "Yes":
  Execute deletion
  Report completion

If user selects "No":
  Cancel operation
  Exit without changes
```

The command-development skill in the plugin-dev plugin (anthropics/claude-plugins-official) calls this guard on destructive operations the "Simple Yes/No Decision" pattern, the first pattern in its interactive-commands reference.